# Troubleshooting: Reviewers Still Cite a Policy That a Claude Code Skill Covers

**Symptom.** Your team wrote a skill (a folder with a `SKILL.md` file of instructions) for a policy, but pull request reviews keep producing findings that cite that policy. These findings are the lagging indicator for a policy skill, and they should fall toward zero once the skill applies the policy while code is being written.

**Cause 1: the skill isn't triggering.** Give Claude the relevant task, phrased in several different ways, and check that the skill loads each time. The frontmatter of `SKILL.md` is the part that says when the skill triggers, so look there if it fails to load.

**Cause 2: the text has drifted from the official policy.** Compare the skill with the policy owner's written version. The leading indicator is useful here: the time between the owner approving a policy change and the updated skill merging, taken from the PR on the skill folder.

**After the fix, confirm delivery.** Engineers receive the new version of a repo skill when they pull the repo. A skill distributed through a plugin takes two actions: release a new version, and have an admin turn on auto-update. For a marketplace you host, auto-update is off by default.

**A limit to keep in mind.** Even a correct skill is advisory. It makes Claude likely to follow the policy, but no session is forced to comply. If the policy must always hold, add a deterministic layer, either a hook that blocks the action or a review pass that re-checks the policy at the pull request.